**Briefing: questions and answers on Meeting Memory by Grain**

*What does the plugin help a user do?*
The Claude marketplace listing for Meeting Memory by Grain, a plugin that works from Grain meeting recordings, names six kinds of task. They are catching up on what changed, finding the source behind a claim or decision, recovering commitments, preparing for meetings, spotting patterns across conversations, and drafting evidence-backed briefs, updates and emails.

*What is included?*
The plugin has six components. In the order the listing gives them, they are follow-up, heads-up, prep-me, what-did-we-say, what-do-i-owe and where-things-stand.

*Which component writes material that can be sent to other people?*
That is the job of follow-up, which the listing describes as drafting sendable work product from Grain meetings.

*What can follow-up draft?*
Its description lists seven forms:

- a follow-up email
- a client recap
- an internal update
- a brief
- a decision log
- an evidence pack
- a ticket

*How does follow-up relate to the plugin's overall description?*
The listing's summary ends with drafting evidence-backed briefs, updates and emails, and each of those three types of document has a counterpart among the forms that follow-up drafts: the brief, the internal update and the follow-up email. The follow-up description adds four more, namely the client recap, the decision log, the evidence pack and the ticket.